**Pull request description: add the GitHub Assistant setup script (Claude Managed Agents, Ruby)**

*What changes.* This adds a one-time provisioning script for our agent on Claude Managed Agents (beta). It runs at setup, and the application reuses the stored agent ID afterwards.

```ruby
agent = client.beta.agents.create(
  name: "GitHub Assistant",
  model: :"claude-opus-5-6",
  mcp_servers: [
    {type: "url", name: "github", url: "https://api.githubcopilot.com/mcp/"}
  ],
  tools: [
    {
      type: "agent_toolset_20260401",
      default_config: {permission_policy: {type: "auto"}},
      configs: [
        {name: "web_fetch", enabled: false},
        {name: "web_search", enabled: false}
      ]
    },
    {type: "mcp_toolset", mcp_server_name: "github"}
  ]
)
```

*Notes for reviewers.*

- The colon in front of `"claude-opus-5-6"` is intentional. The Ruby SDK accepts the model as a Symbol.
- `agent_toolset_20260401` is the built-in toolset. Its `configs` array turns off `web_fetch` and `web_search` by name, because this job does not need the web. Setting `enabled` to true switches a tool on for a job that does.
- That same hash sets the permission policy to `auto` through `default_config`.
- GitHub access comes from an MCP server, which provides tools at a URL. `mcp_servers` declares it, and the `mcp_toolset` entry refers back to it through `mcp_server_name: "github"`.

*Why there is no token in the diff.* The MCP server declaration takes no auth. The credential is kept in a vault, a store of credentials that a session attaches.

*Follow-up.* This script supplies two of the three pieces of the GitHub connection. The third goes in the session code, which must pass `vault_ids: [vault.id]` to `client.beta.sessions.create`.